**A feature grid shows fast mode as available on Google Cloud Vertex AI. So any Claude model there can use it?**

That checkmark covers very few models. On Vertex AI, Google's own platform, fast mode is limited to Claude Fable 5.2 and Claude Mythos 5.2. Claude Opus 5.5 and Claude Opus 5, which have fast mode on the first-party Claude API, do not have it on Vertex AI.

Claude Opus 5.6 is the one conditional case: it counts only if Anthropic's Fast Mode docs page lists it for Vertex AI. The condition isn't special to Google, either. On every platform, Claude Opus 5.6 has no fast mode unless that page lists it, so read the page before planning around the model.